A language school runs its lesson-planning agent on self-hosted Claude Managed Agents 0.16.0. All database traffic passes through a connection pooler in transaction mode, and the developer needs the upgrade's database migration to go around it.

There is a dedicated setting for that, and she must use it. In an upgrade from 0.17.0 or earlier, which includes 0.16.0, the upgrade fails when the migration connects through a pooler in transaction mode. The fix is to give the migration a direct connection of its own. The setting's name depends on the platform:

| Platform | Setting |
| --- | --- |
| Kubernetes | `migrate.database.url` in the server values file |
| Docker Compose | `store.migrate_database_url` |

Its value should be a connection string that reaches the database itself rather than the pooler. She sets it in the new release's files before starting the upgrade.